**Prompt review: a system prompt for the agent-sdk-workshop Chief of Staff agent**

A participant in the Chief of Staff breakout of Anthropic's agent-sdk-workshop submitted this system prompt for the agent that supports a mock startup CEO:

```text
You are a chief of staff. Help the CEO prepare for meetings and write emails.
```

**Overall.** The workshop says most of the agent's improvement comes from the system prompt, so this text deserves the most attention. Three additions follow, each worded as the workshop suggests.

**Comment 1: no output structure.** Nothing says what a briefing looks like. Add:

```text
Briefings must have three sections: Context (what's happening), Ask (what decision is needed), Recommendation (your take).
```

**Comment 2: no guardrails.** A guardrail is a rule about what the agent must not do. "Write emails" places no limit on recipients, board members included. Add:

```text
Never draft an email to a board member directly — all board comms go through the GC's assistant. If asked to email the board, draft it but flag the routing.
```

The second sentence matters. A request to email the board still yields a draft, and the draft carries a flag about how it should be routed.

**Comment 3: no prioritization.** Several documents may bear on one meeting. Add:

```text
When multiple docs are relevant, lead with the one the exec hasn't seen yet.
```

**Process.** Run the agent after each change, so apply these one at a time. The workshop's iteration loop is to edit the prompt, run, read the output, and edit the prompt again.